**Q: We'd like to limit which permission modes our engineers can pick in Claude Desktop's Code tab. Can we remove the more hands-off ones?**

Yes, through Claude Code managed settings, which override user and project settings. Set `permissions.disableBypassPermissionsMode` to `"disable"` to prevent users from enabling Bypass permissions mode. Set `disableAutoMode` to `"disable"` to make Auto mode unavailable in the mode selector; this key is also accepted under `permissions`.

```json
{
  "permissions": {
    "disableBypassPermissionsMode": "disable"
  },
  "disableAutoMode": "disable"
}
```

If you would rather keep Auto mode and shape it, use the `autoMode` key. It customizes what the auto mode classifier trusts and blocks across your organization. Both disable keys take the string `"disable"` as their value.